A team lead keeps posting reminders in chat: "Turn the speed boost off when you're done debugging." People forget, and the next day's sessions start at the higher rate.

Claude Code has a setting for this. Fast mode, which trades a higher cost per token for quicker responses, persists across sessions by default on supported models on the Anthropic API. Adding this to any settings file makes every session start with it off:

```json
{
  "fastModePerSessionOptIn": true
}
```

Users then run `/fast` in each session where they want it.

Where the key lives matters. If managed settings set it, `/fast on` works only in an interactive terminal session. Everywhere else, including non-interactive mode, the VS Code extension and cloud sessions, the command is refused with a message that the organization has disabled fast mode. A lead whose team works in VS Code should weigh that before choosing managed settings.